**My `match` claims are done. What else does the rule need?** Also, what does a matching GitHub Actions run end up holding?

In Anthropic's Terraform example, an `anthropic_federation_rule` named `deploy` sets these arguments alongside `match`:

```hcl
name        = "research-deploy"
issuer_id   = anthropic_federation_issuer.github.id
oauth_scope = "workspace:developer"
target = {
  service_account = { service_account_id = anthropic_service_account.ci.id }
}
workspace_id = anthropic_workspace.research.id
```

An output then exposes the ID of the rule that the workflow authenticates with:

```hcl
output "federation_rule_id" {
  value = anthropic_federation_rule.deploy.id
}
```

A workflow run that matches the rule exchanges its OIDC token for a short-lived access token. On the Claude API, that token acts as the service account in `target`, inside the workspace given by `workspace_id`. With the `workspace:developer` scope, it can manage resources in the workspace but not organization resources.